On a wind farm operator's test machine, the secret for its Claude screening service was left blank, and a forged request passed. The developer wants a sturdier check without new dependencies.

For Inference hooks (Claude Enterprise only), the AI security server that Anthropic calls can verify signatures with Python's standard library alone; Standard Webhooks also publishes libraries for most languages. This function returns `False` for missing headers, a non-integer or out-of-tolerance timestamp, an undecodable secret, or an empty key, which would let anyone forge a signature. It compares bytes because `compare_digest` on `str` raises on non-ASCII input.

```python
import base64, hashlib, hmac, time

def verify(secret: str, headers: dict[str, str], body: bytes) -> bool:
    lowercased = {name.lower(): value for name, value in headers.items()}
    try:
        message_id = lowercased["webhook-id"]
        timestamp = lowercased["webhook-timestamp"]
        signatures = lowercased["webhook-signature"]
    except KeyError:
        return False
    try:
        signed_at = int(timestamp)
    except ValueError:
        return False
    if abs(time.time() - signed_at) > 300:
        return False
    try:
        key = base64.b64decode(secret.removeprefix("whsec_"), validate=True)
    except ValueError:
        return False
    if not key:
        return False
    payload = f"{message_id}.{timestamp}.".encode() + body
    expected = b"v1," + base64.b64encode(
        hmac.new(key, payload, hashlib.sha256).digest()
    )
    return any(
        hmac.compare_digest(expected, c.encode()) for c in signatures.split()
    )
```